**Plugin `GET` calls started returning `400` after someone turned off the Compliance API. Why would those be related?**

Check the scopes on your key. The `read:compliance_org_data` scope grants reads on the Claude Enterprise Plugins API only while the Compliance API is on. With it off, a `GET` request returns `400` when the key has `read:compliance_org_data` but has neither `read:plugins` nor `read:org_audit`. A key created in your organization that carries one of those two scopes doesn't meet that condition.

One kind of key fails differently. A key with no organization of its own, which always has to name its target through the `organization_id` query parameter, gets `404` instead of `400`. It receives that `404` on every request for as long as the Compliance API stays off.